**Filtering Claude Code notifications by type**

To react to one kind of Claude Code notification instead of all of them, a Notification hook uses a matcher, a string that selects the notification type. Four such strings are available according to `hooks-patterns.md`: `permission_prompt`, `idle_prompt`, `auth_success` and `elicitation_dialog`. That file is the hooks reference of the claude-automation-recommender skill, which ships in the claude-code-setup plugin of the anthropics/claude-plugins-official repository and recommends Claude Code automations for a codebase.